**Leaving for the day with an agent mid-task**

*I'm new to this. My terminal is connected to a Claude Managed Agents session through `ant beta:sessions connect`, the agent isn't finished, and I need to go. If I quit now, will I miss what it does overnight?*

You won't. Press Ctrl+C to detach, or Ctrl+D when the input line is empty. Either key disconnects your terminal view and nothing more: the session keeps running without you. Tomorrow, run the same `ant` CLI command with the same session ID. Connecting again loads the session's full history, including the part that happened while you were away. Detaching is also not how you halt the agent. To interrupt it while it's running, press Esc.